A backend developer shares a repository with a frontend team, and each team has written its own rules in its own folder. She worries that an automated reviewer will hold her server code to rules meant for the other team's folder.

The `/code-review` command in Anthropic's code-review plugin (anthropics/claude-plugins-official) limits this by path. Its agents 1 and 2, both sonnet agents, audit changes for compliance with CLAUDE.md guideline files, and they are told: "When evaluating CLAUDE.md compliance for a file, you should only consider CLAUDE.md files that share a file path with the file or parents."

For her changed file, the guideline files that count are the ones along its own path: a CLAUDE.md in the file's directory or in a parent directory, up to the root. A CLAUDE.md kept in the frontend team's separate folder is not on that path, so the agents are instructed not to consider it.